A `200` tool error is a successful HTTP response whose JSON-RPC result carries `isError: true`. When an MCP server behind a Claude connector uses this shape to refuse a protected tool call, sign-in does not start:

```http
HTTP/1.1 200 OK

{"jsonrpc":"2.0","result":{"isError":true,"content":[{"type":"text","text":"Please sign in"}]},"id":1}
```

Claude reads it as an application-level tool failure. The error text is passed to the model as the tool result, the conversation moves on, and the user never sees an authentication prompt. Servers that use lazy authentication, which defers OAuth until a protected tool is called, should avoid this response for refusals.